Three scores grade a Claude-powered recipe-scaling tool for a bakery chain: whether the units are valid, whether the quantities are right, and how wordy the answer is. The report opens on unit validity, while the bakers only care about quantities.

The report from the eval hill-climbing loop for Claude apps (`/claude-api hillclimb`) infers its metrics and performance columns from the results data. The `metrics` and `perf_fields` lists in `_state.json` override that inference. When there are several metrics, the headline is the first one whose kind is `binary`; if none is binary, it is `metrics[0]`. Order decides between two binary metrics, so the developer lists quantities first:

```json
{ "metrics": [
    {"id": "quantities", "kind": "binary", "label": "Quantities"},
    {"id": "units",      "kind": "binary", "label": "Units"},
    {"id": "verbosity",  "kind": "float",  "better": "lower"}
  ],
  "perf_fields": [{"id": "latency_s", "label": "Latency", "unit": "s"}] }
```